A ticket-triage service for a bike-share company is being deployed on a second cloud, and the developer notices that the model's name changes. Claude Opus 4.8 is `claude-opus-4-8` on the Claude API, `anthropic.claude-opus-4-8` on Amazon Bedrock, and `global.anthropic.claude-opus-4-8` on Amazon Bedrock (bedrock-runtime). She now wonders how these names work in general, and what teammates mean when they say "alias" or "pinned snapshot".

A model ID is the string that identifies a Claude model on a given platform. Claude Platform explains the naming on its "Model IDs and versioning" page, which describes how model IDs, aliases and pinned snapshots work:

https://platform.claude.com/docs/en/about-claude/models/model-ids-and-versions

She can read that page before settling the configuration, instead of inferring the rules from the shape of the strings, and then store the correct ID for each platform.